Most calls from an apartment-inspection report app are ordinary Claude API requests, and only a new code path charges usage to landlords' own Claude organizations. The developer asks whether all traffic now needs special handling.

It doesn't. Linked billing, the feature that has customers pay through their own Claude organization, uses this beta header:

```
user-profiles-billing-2026-10-01
```

Only requests that send `billing_policy` need it, so calls without that field can go out without the header.

Before landlords come to depend on the flow, the team should weigh its status. Linked billing apps run on Claude Platform OAuth, which is a Beta Service: prerelease software whose endpoints, parameters, and behavior can change during the beta. It might not be suitable for production use.